# Decision guide: what to send next in a Claude web search turn

The `stop_reason` field of a Claude Messages API response says why the response ended. With the web search tool enabled, it determines what the following request contains.

**If the value is `"end_turn"`,** read the answer, but inspect the `web_search_tool_result` blocks as well. A failed search still arrives with HTTP 200, as a block whose `content` is one object, such as `{"type": "web_search_tool_result_error", "error_code": "max_uses_exceeded"}`, and not a list.

**If the value is `"pause_turn"`,** the API has interrupted a long-running search turn. The right move depends on one beta feature:

* *Resumable Messages not enabled:* make a new request that includes the paused assistant message with no edits.
* *Resumable Messages (beta) enabled:* continue with the response's resumption token. A tokenless continuation that enables the feature can be answered with a 400 error.

**If the value is `"tool_use"`,** Claude is waiting on a client tool, meaning one that your application executes. When web search was called in the same group of parallel tool calls, the API returns this stop reason in place of `pause_turn` and postpones the search. Run your tool and return its result. The API performs the pending search while handling that request.

Consider an agent with web search and a client tool for looking up inventory. If Claude calls both in parallel, the first response stops with `"tool_use"` before any search has happened. The application returns the inventory result, and the search runs in the second request. Resending the message alone, as for a pause, would skip the step that the API is waiting for.